If a lead agent keeps picking the wrong specialist or briefs it with the wrong inputs, look at how the specialists are introduced to it. The lead chooses from two pieces of text per roster entry, so those texts should be written with the lead as the reader. "Writes and runs tests; give it the module path, the behavior to pin down and the test command" tells it both the strength and the input. The two pieces are each agent's `name` and `description` fields in Claude Managed Agents multiagent sessions (beta), where the lead is called the coordinator.